On a computer that has Claude Code managed settings, such as a deployed `managed-settings.json`, Code sessions in Claude Desktop 19.56994.0 or later skip most of what the admin saved as JSON on the Enterprise Admin Console's **Claude Code** page. The fix is one entry in the managed settings:

```json
{
  "parentSettingsBehavior": "merge"
}
```

Hooks need an extra step where those managed settings have `allowManagedHooksOnly` set to `true`. The console's hooks stay inactive in Code sessions on such a computer, so they have to be placed in the managed settings as well.